**Q: When does the TRES Finance ERP rules skill kick in? Can I call it myself?**

A: Yes, you can invoke it directly. The tres-erp-rule-suggestions skill in the TRES Finance plugin for Claude Code is marked user-invocable in its front matter:

```yaml
name: tres-erp-rule-suggestions
user_invocable: true
```

Its description also names a trigger: a user asking to create, review, or fix ERP rules or accounting mappings for an organization. So the skill covers more than first-time setup. A request to check an organization's current mappings on Tres Finance, or to repair a rule that is wrong, matches the trigger just as a request to build new rules does.